**Writing a rule to keep stray markup out of Claude Opus 5's answers. Be specific about the tag, or keep it broad?**

Keep it broad. When thinking is disabled, Claude Opus 5 can occasionally emit `<thinking>` tags or other internal XML tags into the response the user sees. Specific wording seems like the natural fix, but instructions that call out thinking tags by name are less effective than the general form. Use a rule like this one:

```text
Do not include internal or system XML tags in your response.
```

Also check your system prompt for any rule telling the model not to think or not to reason, and remove it, since it increases tag leakage. If you are able to leave thinking enabled at a lower effort level, that is the primary mitigation.